**Q: I'm scripting the setup of a new Slack channel for Claude Tag. What happens to settings I skip, and what happens if I send one as null?**

The settings in a request that sets a Slack channel up are held by `BetaClaudeTagSettingsCreate` in the beta Claude Tag API. It has two rules. A setting left out of the request is not set. A setting sent as null is cleared. Changing settings uses a separate object, `BetaClaudeTagSettingsUpdate`, which treats omission differently: there, a setting left out is unchanged, and a setting sent as null is cleared so that it is inherited.